**Q: I assumed `science_entitled_user_count` depends on whether Claude Science is switched on for the org. Is it really just another usage number?**

Neither assumption holds. In Get Activity Summaries (`GET /v1/organizations/analytics/summaries`, Claude Enterprise), `science_entitled_user_count` is the number of users who hold a Claude Science seat entitlement, granted through per-seat RBAC, at the time of the daily snapshot. It measures entitlement and not activity, which makes it the top of the Claude Science funnel. The count is independent of the org-level Claude Science toggle. For usage, read `science_daily_active_user_count` and its weekly and monthly counterparts. The entitlement field is null when the response is scoped to an RBAC group, and it is omitted while the per-product breakdown is not enabled for the organization.